**`client.beta.messages.create` with a near-full context window**

`client.beta.messages.create` in the Anthropic Python SDK can send a large input to `claude-opus-5-6` while asking for as much output as fits. Setting `max_tokens=20000` keeps the call below the roughly 21k level above which the Python SDK requires streaming. Afterward, `stop_reason` shows whether the context window was the limit.

```python
client = anthropic.Anthropic()

response = client.beta.messages.create(
    model="claude-opus-5-6",
    max_tokens=20000,
    messages=[
        {"role": "user", "content": "Large input that uses most of context window..."}
    ],
)

if response.stop_reason == "model_context_window_exceeded":
    print("Response reached model's context window limit")
```